**Failure cases for "get workflow"?**

*Managed Agents beta. Writing a runbook. List of situations where the dynamic workflow can't be had, and the fallback.*

In Claude Managed Agents, the only route to the workflow is a paid turn in which the agent prints it. That route is closed in cases like these:

- The session has had no run yet.
- A run is still open.
- The session is archived.
- The agent no longer has the workflow, which can follow an `agent.thread_context_compacted` on the primary thread.
- The printout's phase names don't match `workflow_run.created`, allowing for its 64-character cut.
- The session's owner declines the paid turn.

In each case, say that the workflow wasn't available and work from the run's events and threads.